Customer support tickets differ from one another, and a ticket may be better served by handling that is specialized for its kind. One approach is to look at the characteristics of each incoming ticket and then choose, at run time, which specialized LLM path should process it. In the Claude Cookbook notebook "Basic workflows", published by Anthropic in December 2024 as a set of sample implementations, support tickets illustrate this input-driven selection, and the workflow is named routing.